Mara builds training simulations for a hotel chain and wants three Claude agents to play a manager, a receptionist and a chef. Her prototype copies the same loop three times with the role text pasted into each copy.

The fixed N-agent team pattern in the Claude Cookbook recipe "Async multi-agent orchestration" (published June 8, 2026; Anthropic Python SDK plus asyncio) avoids that duplication. It uses three agents, one lead and two helpers, and keeps each short persona task in a `TASKS` dict keyed by agent name:

```python
TASKS = {
    "lead": "You are the lead. Introduce yourself to the others. Once everyone has introduced "
    "themselves, finish with a one-sentence summary of the team.",
    "helper1": "You are a backend engineer named Ada. Introduce yourself to the others, then wait "
    "for their replies.",
    "helper2": "You are a designer named Bo. Introduce yourself to the others, then wait for their "
    "replies.",
}
```

A single function, `run_agent`, is the recipe's tool-use loop for every agent. Each agent's task goes in as its opening user message, for example `first_user_turn=TASKS["lead"]`. Mara keeps the three keys and rewrites the three strings for her hotel roles.